Deactivating an organization in Claude for Government revokes all of its admin API keys, the read-only credentials that scripts use to read audit events and usage reports. Revocation can't be undone, so the old keys don't return with the organization. If Anthropic reactivates the organization, new keys have to be created for the tools that read its data.